Twenty results per page, newest first, is what you get by default when listing your own Amazon S3 buckets in the Enterprise Frontier Safeguards beta. An organization with 45 buckets can collect them in a single response through `?limit=`, which accepts up to 1,000, or walk the pages by passing each response's `next_page` value as `?page=`. Both approaches use the Admin API endpoint `GET /v1/organizations/external_storage`.